On some managed Kubernetes distributions, Service addresses come from a CIDR that lies outside the standard private ranges. This affects Claude Platform MCP tunnels (research preview) when entries in `gateway.config.routes` point at Services inside the cluster. To account for the tunnel's upstream IP validation in that case, extend the Helm chart's `values.yaml` with `gateway.config.upstream.allowed_ips`.